A designer wants a chart for a dark dashboard panel and dreads fixing unreadable gray text and invisible gridlines by hand. In the graphing skill of the claude-tag-data-viz plugin (anthropics/claude-tag-plugins), the chartkit function `theme(bg, font)` handles this. It sets matplotlib rcParams and returns resolved colors. Foreground colors derive from the background's luminance, so passing a dark `bg` produces a correct dark chart:

```python
import chartkit as ck
c = ck.theme(bg="#0f1419")
```

The returned object carries the fields `bg`, `dark`, `text`, `muted`, `grid`, `spine`, `accent`, `secondary`, `series` and `font_css`. Plotting code then refers to values such as `c.accent` and `c.secondary`. Calling `ck.theme()` with no arguments uses the defaults.